**Can I treat the Claude Tag API's channel list as fixed while read-only mode is on? Only my code should be adding channels.**

No, the list can still grow. Read-only mode refuses setting a channel up in claude.ai's administrative settings, but three allowed actions can set one up as a side effect, after which it appears in the API's list of channels:

- Someone uses Claude in the channel for the first time.
- Someone saves an allowed setting on the channel, such as the reply mode.
- Someone adds Claude to the channel in Slack, unless Claude is off there. (Slack Connect channels, shared with another organization, can be set up even then.)

Your code should expect channels it didn't create. The Claude Tag API is a beta for Claude Enterprise organizations only.